**`local_execution_settings_changed` on Claude Desktop deployment activities**

`local_execution_settings_changed` is an optional array of strings on the `claude_desktop_deployment_configuration_updated` activity in the Compliance API feed (`GET /v1/compliance/activities`). It lists the local-execution settings of the Claude Desktop deployment configuration, such as settings that run or read something on members' machines, whose value the update added, changed or removed. Organization-wide and per-group settings are both covered. Entries are setting paths, and the values are never included.

```json
{
  "local_execution_settings_changed": [
    "inference.credential.command",
    "mcp.localStdioEnabled",
    "mcp.managedServers[\"<server name>\"].toolPolicy"
  ]
}
```